How often is it worth paying to see the agent's plan? A developer at a regional bus operator, whose agent checks hundreds of timetable pages for conflicts, wants a rule for the on-call handbook.

In Claude Managed Agents (beta), the plan is a dynamic workflow, and reading it means asking the agent in a paid turn once the work is done. Three situations justify that turn:

- Results differ from run to run.
- A phase of the run is open, yet no thread (a helper agent's own event stream) is created.
- The run is the first one after a change to the agent's system prompt.

The workflow should also be read before editing anything to improve a past run's quality, cost or speed. Routine operation doesn't need it. Following a run through `workflow_run.created` and `workflow_run.status_ended`, or reporting its result or cost, works without the workflow.